**File size and format checks before upload**

A file size and format check is an environment inspection step for a video creation agent built on Claude. Environment inspection means that Claude observes its environment to understand what its actions produced. The agent's system prompt can instruct Claude to check file sizes and formats before attempting uploads. Timing is part of the instruction: the check comes ahead of the upload attempt, which helps Claude catch errors early.